Viewing Zoom Rooms data across all users without changing it calls for Get and List APIs only, such as List Zoom Rooms, Get Zoom Room profile, Get Zoom Room settings, List Zoom Room locations, List Zoom Room devices, List device profiles, List Digital Signage library playlists and Get Zoom Rooms virtual controller URL. The classic OAuth scope made up entirely of such operations is `room:read:admin`, documented in the oauth skill of the Zoom plugin for Claude in anthropics/knowledge-work-plugins.